Anthropic Human Review can be turned off by an Organization Admin once the terms for Enterprise Frontier Safeguards (in beta) are accepted. On Claude Models on Google Cloud (Anthropic managed), turning it off for a workspace also turns on Access Transparency for that workspace. Access Transparency records Anthropic personnel access to the data that it covers, and it can't be turned off once it's on.